**Proving to my lead that a thinking adjustment worked**

*Junior dev here. I'm supposed to change how much Claude reasons in our support bot and then show evidence that it helped. I tried three questions by hand. What would count as real evidence?*

Use a sample of real traffic. With adaptive thinking on the Claude API, Claude decides separately for each request whether to think and for how long, so the effect of a change shows up across many requests. Each response reports its amount in `usage.output_tokens_details.thinking_tokens`, and tracking that value over the sample reveals what your adjustment did.

Do the comparison before release. Take one fixed set of requests, send it once with the change and once without, and set the results side by side. The same procedure applies whether you edited a prompt or picked another effort level.